**Do the rating bounds in a coffee app have to go?**

A roaster's tasting app defines each review as a Pydantic model in Python, with acidity limited to a range of 1 to 10. After learning that Claude's structured outputs, which hold responses to a JSON schema, don't support `minimum` or `maximum`, the developer starts deleting those bounds from the model.

The deletion isn't needed. When a Pydantic model contains unsupported constraints, the Python SDK removes them from the schema that it sends to the Claude API and validates them client-side. The TypeScript SDK treats Zod schemas the same way. The acidity range is still checked, but by the SDK on the app's side.

This help stops at raw schemas. A schema written directly into `output_config` is sent unchanged, so a developer taking that route leaves the unsupported constraints out and checks the bounds in code.